**Q: I've shipped on the Claude API for a while without ever counting tokens. The API rejects oversized input anyway, so what am I actually missing?**

You're missing early warning and cost control. Without token counting, your app learns that an input is too long only when the request fails. The failure also catches only inputs that don't fit the model. Anything that does fit gets sent, however much that request costs, and longer requests cost more. A PDF-summarizing app, for instance, would send every manual that fits. Calling `client.messages.count_tokens()` first returns the request's input tokens, so you can send it only when it's under a limit you set and otherwise ask the user for a shorter file. The counting call is free.